After a contract mobile developer joined a project channel as a Slack guest, an engineering lead found that Claude could no longer reach a repository set up for the whole workspace, although a connection added to that channel kept working.

This is how Claude Tag in Slack behaves when **How should Claude work in channels with guests** is set to **Channel only**, a value that takes effect on the **New** Claude Tag version. While a guest is present, Claude drops the bundles, connections, repositories, and instructions that come from the workspace or the organization. A bundle attached directly to the channel, a connection set directly on the channel, and the channel's own instructions still apply.

The lead should check what is attached at channel level, because the contractor can have Claude use any connector or repository that still applies while a guest is present.